**Q: I thought uploaded files were only for Messages API calls. We're moving to Managed Agents, so do we lose the Files API?**

You keep it. The Claude Files API works with Managed Agents as well as with the Messages API, but usage differs by product.

Managed Agents gives you two ways to use a file. The first is to mount it in the session's sandbox. The second is to refer to its `file_id`, the unique ID returned when the file was uploaded, in a `user.message` event.

For comparison, your Messages API code refers to the `file_id` in a `document`, `image` or `container_upload` block. When you migrate, decide for each file whether to mount it in the sandbox or reference it in a `user.message` event.